**Allow Auto mode** (`autoModeEnabled`) is the Claude Desktop setting to turn off when an LLM gateway or its model provider can't return verdicts, the provider's decisions on actions, by the time Claude Code's built-in safety check ends on February 16, 2027. Turning it off removes Auto mode from both tabs. Should turns in the Claude tab still fail in **Manual** mode afterward, the administrator also turns off **Server-side Auto mode checks**. Neither change applies to a user until that user quits and reopens Claude Desktop.